**What Claude Cowork is**

Claude Cowork is Anthropic's product for working alongside Claude over time. The Claude Help Center describes it as a way to collaborate with Claude on shared workspaces and long-running tasks. Both halves of that description matter. "Shared workspaces" points to where the collaboration happens, and "long-running tasks" points to the kind of work involved, which extends beyond a quick question and its answer.

Cowork is available in three places: on the web, on desktop, and on mobile. A person who wants to use it is therefore not limited to one type of device.

Within Cowork, tasks can be organized with projects. Someone who is planning a product launch and also preparing a quarterly report could use projects to keep the tasks for those two efforts in order.

Newcomers sometimes assume that Cowork contains a separate assistant from the one they already talk to in chat. The Help Center states otherwise: Claude Cowork and chat are one Claude.

**Review questions**

1. *How does the Claude Help Center describe Claude Cowork?* It describes Cowork as collaboration with Claude on shared workspaces and long-running tasks.
2. *On which platforms can Cowork be used?* It can be used on web, desktop, and mobile.
3. *Which feature organizes tasks in Cowork?* Projects organize tasks.
4. *How do Cowork and chat relate?* They are one Claude.